An intern at a bicycle manufacturer tries to connect the company's Claude organization to a warranty-reply drafting tool and can't finish the approval. The tool's developer needs to explain who should do it instead.

The tool uses Linked billing, a beta feature of Claude Platform OAuth that lets customers pay for a product's Claude usage through their own Claude organization. Linking has two steps. Someone clicks the "Link your Claude organization" button inside the product, then approves the app on Claude's approval page. Approval requires the Admin or Billing role in the manufacturer's Claude organization, so a person with one of those roles has to complete it.

The choice between eligible approvers has no lasting effect. The connection that linking creates belongs to the manufacturer's organization, not to the individual, so it stays in place if the approver later leaves the company.